**Q: I'm about to build my first MCP server in Python. Do I really have to write a JSON schema by hand for every tool?**

You can skip that if you use the official MCP Python SDK. MCP servers expose tools, and each tool needs a JSON schema so that Claude knows which inputs to send. With the SDK, you write an ordinary Python function, put a decorator on it, and the schema is generated automatically from the function's signature.

The SDK brings three other conveniences. A server takes very little boilerplate to create, tools are simpler to define because the decorator does the work, and type validation and error handling are covered by the SDK. Your effort goes into the function body and into good names and descriptions instead of into schema files.